**I've shipped plenty of webhook services. Once a Zoom Rivet server's receivers are up, what does the Zoom plugin's guidance say is left to do?**

Two steps remain in the seven-step lifecycle pattern that the `rivet-sdk` skill, in the partner-built Zoom plugin for Claude, lays out for Zoom Rivet. Step six is to persist tokens and state for OAuth workloads and to enforce signature verification. Step seven is ongoing: monitor module-specific failures, and rotate secrets and version in step with the changelog cadence. The persistence advice is tied to OAuth workloads, while monitoring is framed around failures specific to each module.